Late one evening, Sergei gets into a sharp argument on the Model Context Protocol (MCP) Discord, and the other person files a complaint about the exchange. Sergei normally handles such complaints himself, and he is tempted to review it and close it quickly because he knows exactly what happened.

He must stay out of it. Sergei is a Community Moderator, the MCP role focused on moderation and Code of Conduct enforcement. SEP-2148, MCP Contributor Ladder (created 2026-01-15, status Final and preserved as a historical record), requires moderators to recuse from any incident in which they are personally involved. Core Maintainers handle such incidents directly, so handing the report to a fellow moderator is not the defined route either. Sergei steps aside from triage and response on this report, and Core Maintainers take the matter up.